**Immutable fields on a vault credential**

`mcp_server_url`, `secret_name`, `token_endpoint` and `client_id` are immutable on a Claude Managed Agents (beta) vault credential, so an update cannot alter them. The fields that an update can change are the secret values, `display_name`, and, on environment-variable credentials, `injection_location`, which controls whether the secret is substituted into request headers, request bodies or both.